**Q: Someone else listed our endpoint URL in the MCP Registry under their own server name! We published first. Isn't the URL ours, and can they now mess with our listing?**

Publishing first doesn't reserve the URL. In the MCP Registry (currently in preview), multiple server names can reference the same remote URL, and an existing listing does not prevent another publisher from listing that URL under a namespace they control.

The shared URL gives them no rights over your listing, though. Sharing a URL does not grant permission to publish, edit, or change the status of another publisher's listing. That limit runs in both directions: they gain no permission over your record, and you gain none over theirs.